**Q: Do I have to open outbound ports in my sandboxes before `web_search` and `web_fetch` will work? This is self-hosted Claude Managed Agents, and our sandbox networking is locked down tight.**

Sandbox networking plays no part here. On a self-hosted Claude Managed Agents server, the inference provider carries out every search and every fetch, outside your sandboxes, so a sandbox's network rules don't apply to either tool. That also means that a strict sandbox doesn't restrict what these two tools can read.

The controls that do apply are each agent's own web search and web fetch restrictions and the server-wide settings, such as `web_tools.allowed_domains` or `web_tools.blocked_domains`. Even with a domain list, each search query still goes to the search service. Both tools stay off until you turn them on in the server's settings file.